**Managed settings hooks and mod `tool.call` hooks**

Hooks defined in managed settings take precedence in Claude Code's ordering: they run before the `tool.call` hook of any mod. `tool.call` is the event that fires when Claude Code is about to run a tool, and mods handle it to refuse, change, or pass on the call. If a managed hook blocks the call, that call never reaches any mod's `tool.call` hook.